`client.organization.plugins.installation_settings.remove` is the Python SDK method that removes one target's installation setting from an organization-owned plugin through the Claude Enterprise Plugins API. The target, here a group's `rbac_group_` ID, is the positional argument, and the plugin ID goes in the `plugin_id` keyword argument. The call requires an Enterprise Admin API key with the `write:plugins` scope.

```python
client = anthropic.Anthropic()

removed_setting = client.organization.plugins.installation_settings.remove(
    "rbac_group_01F3xQqQzXyWvUtSrQpOnMlK",
    plugin_id="plugin_01Hq3vX8kZcN2mB7pR4tY9wL",
)

print(f"plugin_id: {removed_setting.plugin_id}")
```